# How to set a pooled group budget on a Claude Enterprise plan

A pooled group budget is one monthly amount shared by all members of a group. The feature is in beta for Enterprise plan organizations. Primary Owners, Owners, and custom roles with the Billing permission set to "Can manage" can set it.

**Check first**

- The group exists in Organization settings > Groups.
- The group has a monthly spend limit, because the pooled budget sits on top of that limit.
- You have chosen a group to start with. A single team with a clear owner is a good first choice.

**Pick the amounts**

Use last month's actual spend rather than an estimate. A good starting point is about three times last month's group spend for the pooled budget, and about three times the top spender's spend for the member monthly limit. Suggested numbers appear automatically when you edit the group's limits. To verify them, filter the members table in Analytics to the group, add up the spend, and sort by spend. The first row is the top spender.

**Set both values**

1. Go to Organization settings > Usage.
2. Scroll to Spend limits and open the "By group/tier" tab.
3. Click the menu button to the right of the group and select "Edit limits."
4. Under Pooled monthly budget, select "Set amount." A suggestion based on the group's recent usage is filled in, and you can change it.
5. Under Member monthly limit, click "Use" to accept the suggested limit, or enter your own.
6. Click "Save."

When the member monthly limit is too low for the pooled budget, a warning appears with an option to raise it.